**Most of my week is spent on what we owe suppliers, and I keep seeing the Xero plugin for Claude described in terms of invoices and customers. So it doesn't cover the payables side, does it?**

It does cover it. The Xero plugin in the Claude marketplace lists four tools for bills, payables and purchasing: `get_bills`, `get_repeating_bills`, `get_aged_payables` and `get_purchase_orders`. Repeating bills get a tool separate from `get_bills`, and purchase orders have a dedicated tool too. Keep in mind that Claude connects to Xero with read-only access through this plugin, so these tools are for looking up bills, payables and purchase orders, not for changing them.